Console Admin API keys manage an entire Claude Console organization, and only admins can create them. They differ from Developer API keys, the other key type in a Claude Console organization, in both job and reach. A Developer API key is for calling Claude, and it does so in one workspace or in several. Workspaces are the parts of the organization in which requests to Claude run.